After a year of growth, a podcast-production company wants to point its self-hosted Claude Managed Agents server at new storage. The migration checklist ends with "delete the old storage," on the assumption that existing transcripts and cover images will follow the setting to the new location.

They won't. The file store is the bucket or directory that holds the contents of each file in the Files API, which is in preview on self-hosted servers. Files stay in the store where they were first saved, so the company should strike that last step and keep the earlier store.

What happens next depends on its kind. The server can still read an earlier bucket that it has access to, while files in an earlier directory return a `500` error until the store is changed back. A database backup is no substitute, since it doesn't include file contents.